An app that follows live transcription in the Zoom Video SDK for Web can react to five kinds of occurrence, according to the Zoom plugin's guide in Anthropic's knowledge-work-plugins repository. New text arrives through `caption-message`, and a status change through `caption-status`. Captions switching on or off raises `caption-enable`. Two events report host actions: a locked language raises `caption-language-lock`, and captions disabled by the host raise `caption-host-disable`. The guide's React component subscribes to two of these with its own handler functions.

```javascript
client.on('caption-message', handleCaption);
client.on('caption-enable', handleEnable);
```